**Q: Is archiving a vault credential just another name for deleting it? I see both in autocomplete in the Go SDK and figured one was an alias.**

Neither is an alias. On the beta service `client.Beta.Vaults.Credentials` in the Anthropic Go SDK, they are separate operations, each with its own endpoint, params struct and return type.

`Delete` takes `anthropic.BetaVaultCredentialDeleteParams`, sends DELETE /v1/vaults/{vault_id}/credentials/{credential_id} and returns `*anthropic.BetaManagedAgentsDeletedCredential`.

`Archive` takes `anthropic.BetaVaultCredentialArchiveParams`, sends POST /v1/vaults/{vault_id}/credentials/{credential_id}/archive and returns `*anthropic.BetaManagedAgentsCredential`, the type that `Get` also returns.

Both methods accept the `credentialID` string as their positional argument. Since the results differ in type, code that handles one result can't be reused unchanged for the other.